When an advisor thread in Claude Managed Agents (beta) is terminated without delivering advice and the primary thread halts along with all the others, the pattern matches an interrupt aimed at the entire session. Consulting an advisor model does not shield any thread from that stop. A client that wants to drop only the consultation targets the advisor thread by its `session_thread_id`; the event that halts everything is the session-level `user.interrupt`.